**Q: Token counts via Foundry: still in the response body, or some Azure-specific field?**

Read them from the `usage` object, as usual. Responses from Claude in Microsoft Foundry follow the standard Claude API response format, and `usage` is part of it. In Python with Anthropic's SDK:

```python
import os
from anthropic import AnthropicFoundry

client = AnthropicFoundry(
    api_key=os.environ.get("ANTHROPIC_FOUNDRY_API_KEY"),
    resource="example-resource",
)

message = client.messages.create(
    model="claude-sonnet-5-6",
    max_tokens=1024,
    messages=[{"role": "user", "content": "Hello!"}],
)
print(message.usage)
```

Replace `example-resource` with your resource name, and use your deployment's custom name in `model` if it has one. For Foundry-specific details, look at the HTTP response headers, which carry the request identifiers `request-id` and `apim-request-id` (Azure API Management) that you give to support.